Neither an off switch nor a token budget works for managing thinking on Claude Sonnet 5.6, Claude Opus 5.6 or Claude Opus 5.5. Both `thinking: {type: "disabled"}` and `budget_tokens` end in a Claude API 400 reading `"thinking.type.disabled" is not supported for this model`. The working approach drops the `thinking` parameter and picks a depth level instead. That level is `output_config.effort`, which is `medium` when the request does not set it.